**What is `organization_role` on an Anthropic service account for?** *First week with federation, and I don't see why the account has a role when the rule already has a scope.*

The role limits which scopes a rule may hand out. A service account's `organization_role` is one of two values, `developer` or `admin`. In Workload Identity Federation, each federation rule targets a service account and sets an `oauth_scope`, the set of endpoints its minted tokens can call. The targeted account's role determines which of those scopes the rule can grant.

Two scopes need the `admin` role: `org:admin`, which opens the Admin API, and `flagged_messages:read`, which covers the Safety Cases API endpoint that reads a flagged message. For either one, target a service account with `organization_role=admin`.